**Total beginner here. I pasted the Claude Code install line into a black terminal window on my Windows laptop and it said `'irm' is not recognized`. Did I break something?**

Nothing is broken. That message tells you the window is CMD, while the line you pasted is the PowerShell installer for Claude Code. There are two ways forward.

The first is to switch shells. Type "PowerShell" into the Start menu search, open it, and run the same command there:

```powershell
irm https://claude.ai/install.ps1 | iex
```

The second is to keep your CMD window and use the installer written for it:

```batch
curl -fsSL https://claude.ai/install.cmd -o install.cmd && install.cmd && del install.cmd
```

Afterward, run `claude --version` in a fresh terminal to check that the install took.